Chen, a network technician, set `HTTPS_PROXY` on the hosts that run his company's Claude Code cloud tasks. He now searches the corporate proxy's logs for connections to the team's new credential-adding proxy and finds nothing.

The logs are right. In a Claude Code self-hosted environment, which is in public beta on Team and Enterprise plans and off by default, the self-hosted Agent Proxy is separate from the corporate egress proxy. The Agent Proxy, itself in public beta and dependent on Claude Tag, runs in your network and adds saved credentials to sessions' requests. The runner, the program that executes sessions, and its sessions connect to the Agent Proxy directly and ignore `HTTPS_PROXY` for it.

Chen therefore needs a direct network path from each runner host to the Agent Proxy. He also can't combine the runner's `--agent-proxy-url` flag with `--proxy-authorization-command` or `--proxy-authorization-file`.